Namespace first, account name second: the subject `system:serviceaccount:inference:claude-inference` identifies the Kubernetes service account `claude-inference` in the namespace `inference`. When AKS pods use Entra Workload Identity to call the Claude API, the managed identity trusts the cluster's OIDC issuer for that specific account. You establish the trust by passing the subject, the issuer URL saved in `AKS_OIDC_ISSUER` and Entra's fixed audience to `az identity federated-credential create`:

```bash
az identity federated-credential create --resource-group <RESOURCE_GROUP> \
  --identity-name claude-inference-identity --name claude-inference-aks \
  --issuer "$AKS_OIDC_ISSUER" \
  --subject system:serviceaccount:inference:claude-inference \
  --audience api://AzureADTokenExchange
```